**Q: What exactly does the Claude API promise with strict tools, and does the promise cover every response?**

Strict tool use (`strict: true` on a tool definition) gives two guarantees, and both are tied to one condition: the response's stop reason is `tool_use`.

1. The `input` field of the `tool_use` block, which holds the arguments for the call, strictly follows the tool's `input_schema`.
2. The tool `name` is always valid, meaning it comes from the tools you provided or from server tools.

Don't assume either one for a response that ends differently. For example, a response can in rare cases stop with `schema_enforcement_failed`; discard it and don't run its calls. Have your handler confirm that the stop reason is `tool_use` before it executes anything.